**My agent doesn't have a crypto wallet. Does that mean it can't get a Countersignatory order paid for?**

A wallet is only one of two routes. When an agent calls `countersignatory_place_order`, Countersignatory creates an unpaid order and returns two ways to pay. The first is an x402 payment request, settled in USDC on Base, which is meant for an agent with a wallet. The second is a card checkout link, meant for a person. An agent without a wallet can therefore place the order, and a person can pay through the card link. Countersignatory is the Claude marketplace plugin through which an agent buys a human's approval, verification or judgment, and both payment options come back from the same tool call.